A team that wants to configure single sign-on, provisioning, or directory sync can find the Claude Help Center's guidance on all three in one place. That guidance amounts to 15 articles, ranging from what to consider before enabling single sign-on (SSO) to troubleshooting for individual identity providers. The Claude Help Center groups these articles under the collection name "Identity management (SSO, JIT, SCIM)".